**We run Claude both on the Claude API and on Microsoft Foundry. Can one "give up on fast, go standard" routine serve both?**

The trigger is shared, but the second step differs. On either platform, catch the rate limit error from your fast mode request (fast mode being Claude's higher output speed option) rather than waiting for capacity. On the Claude API, resend the same request with `speed: "fast"` removed. On Claude in Microsoft Foundry, the deployment decides the speed and fast mode requests leave out `speed`, so switch deployments instead: for example, from one of `claude-opus-5-5-fast` to one of `claude-opus-5-5`.

To reach the fallback without delay, set the SDK's retry count (`max_retries` in Python) to `0` on the first attempt; that also disables retries for overloaded and internal server errors. Expect a prompt cache miss after the switch.